Attribute Contract Fulfillment, found in the SP Connection for Claude in the PingFederate Admin console, shows where the email sent at single sign-on comes from. To confirm an SSO/SCIM email mismatch, find the `email` attribute there and trace it back to the IdP adapter or LDAP data store. Separately, trace the email source in the SCIM provisioning connector or outbound provisioning channel for Claude. Two traces ending at different directory attributes confirm the mismatch. This check is for Claude Enterprise plans and Console organizations using SCIM.